Engagement switching in Zoom Contact Center happens when an agent moves between active engagements. The app instance may remain alive through such a switch while the visible context changes. According to the Zoom plugin's guide "Contact Center App Lifecycle and Context Switching," in Anthropic's knowledge-work-plugins repository, state that is global rather than scoped to an engagement leads to data corruption and agent frustration.